Teams testing a new model can follow four practices. First, base the eval on the inputs and standards of real work. Second, try every effort level, choose a default and check it again when a new model arrives. Third, score latency, cost and variance in addition to the task pass rate. Fourth, drop tasks and write harder ones as the eval approaches saturation. These four points form the closing checklist of Anthropic's article "How to evaluate new models: four best practices from six teams."